Repeating the same request later is the right response to some failed plugin marketplace validations in the Plugins API for Claude Enterprise organizations. The retry cases are `marketplace_host_rate_limited`, `marketplace_host_server_error`, `marketplace_host_timeout`, `marketplace_host_unreachable`, `marketplace_repo_access_denied`, `marketplace_validate_deadline_exceeded` and `marketplace_validate_network_error`. A value outside that list usually signals a problem needing a fix, explained in the report's `manifest_error` text, and clients should expect that further codes may appear. All of these values arrive in the report field `manifest_error_code`.